Lindiwe's logs show Zoom's servers sending a small message with a timestamp on both of her streaming connections, and she wonders whether her client should answer and where.

Those are Zoom RTMS heartbeats. As the manual WebSocket example in the Zoom plugin for Claude (`anthropics/knowledge-work-plugins`) shows, the server sends KEEP_ALIVE_REQ, `msg_type` 12, on the signaling (control) WebSocket and on the media (data) WebSocket. The client replies on the socket that received the request with KEEP_ALIVE_RESP, `msg_type` 13, and echoes the request's `timestamp`. The media handler does it this way:

```javascript
case 12:  // KEEP_ALIVE_REQ
  const mediaWs = mediaConnections.get(streamId);
  if (mediaWs) {
    mediaWs.send(JSON.stringify({
      msg_type: 13,               // KEEP_ALIVE_RESP
      timestamp: msg.timestamp
    }));
  }
  break;
```

The signaling handler has a matching case that replies through `signalingConnections`. Lindiwe adds the response to both of her handlers.